**The error that returns every morning**

Each morning Rafael, a game developer, types `unset ANTHROPIC_API_KEY` before starting Claude Code. Whenever he forgets, Claude Code reports that his key belongs to a disabled organization. He wants to stop repeating the workaround.

To make the change permanent, he looks in `~/.zshrc`, `~/.bashrc`, or `~/.profile` for lines of this form and removes them:

```bash
export ANTHROPIC_API_KEY=...
```

On his Windows machine, the places to check are the PowerShell profile at `$PROFILE` and his User environment variables.

The key can also come from elsewhere. If the same message appears again after he unsets the variable, he removes `ANTHROPIC_API_KEY` from any `.env` file he loads and from the `env` block in his Claude Code settings files. Running `/status` inside Claude Code confirms which authentication method is active afterward.